**My stream parser has worked for ages. Can I leave it alone after enabling resumption?**

*I assumed the beta only touches what I send to the Claude API.*

It affects what comes back as well. Resumable Messages (beta, header `resumption-2026-10-08`) defines its own response fields, stop reasons and stream events, so review the code that reads them.

Two details show why. A stream can repeat output, and such a delta is marked `replayed: true`. Skip it in your display if you already showed that output, but still build the content block from every delta. Also, the resumption token, which you send back to continue the turn, arrives only at the end of a response. If the connection drops during a turn's first request, you can't resume it and need ordinary streaming error recovery.